If one point in a drafted investment memo reads as vague, you can tell Claude which point it is and which figure should support it. "Too generic on point two. Use the customer count from the deck." is Anthropic's example of such a follow-up: it directs the rewrite to a particular number in a particular file. Drafts can be refined this way in Claude for Word, the add-in for Microsoft Word that is generally available to Pro, Max, Team, and Enterprise plans.